Content tailored to a particular intervention and indication needs data about both. Similar trials, FDA guidance, disease background and the recommended design come from the Step 1 clinical research summary, while the intervention's type, name, indication and initial context come from the intervention metadata. The chosen protocol template sets the structure and regulatory requirements. That is how Sections 1-6 are assembled by the Step 2 Clinical Protocol Foundation subskill of the clinical-trial-protocol skill, a Claude Code skill in the anthropics/healthcare GitHub repository.